Stopping an asynchronous Claude batch touches two places in a TypeScript program. The results handler needs a branch for requests whose type is `"canceled"`, and the stop itself is one awaited call that returns the batch in the `"canceling"` status. That call is the Message Batches API's `client.messages.batches.cancel()`, given the batch's `id`. Both pieces appear here, with an `Anthropic` client, a created `messageBatch` and a `result` from `client.messages.batches.results()`.

```typescript
await client.messages.batches.cancel(messageBatch.id);

// In the results handler:
switch (result.result.type) {
  case "canceled":
    console.log(`[${result.custom_id}] Canceled`);
    break;
}
```